# Worked Example: Four Repository States, Four Hook Messages

`validate-commit.sh` is the bash script that the example `code-quality` plugin runs as a `Stop` hook. The plugin is the standard example in the plugin-structure skill of Anthropic's plugin-dev plugin for Claude Code. Every run ends with one of four JSON messages, and the cases below show which repository state leads to each.

**Case 1: nothing uncommitted.** The script begins with `set -e` and then tests `[[ -z $(git status -s) ]]`. The status output is empty, so it prints `{"systemMessage": "No changes to validate. Task complete."}` and exits 0.

**Case 2: `src/api/users.js` is edited but not staged.** The first test finds a change, and the script moves on to collect files:

```bash
CHANGED_FILES=$(git diff --name-only --cached | grep -E '\.(js|ts|py)$' || true)
```

This command lists only staged files, and of those only JavaScript, TypeScript and Python files, so the unstaged edit is left out. With an empty list, the output is `{"systemMessage": "No code files changed. Validation passed."}` and the exit code is 0.

**Case 3: the file is staged and its linter passes.** The `ISSUES` counter, which counts files whose linter failed, stays at 0. The script prints `{"systemMessage": "Code quality checks passed. Ready to commit."}` and exits 0.

**Case 4: the file is staged and its linter fails.** `ISSUES` is now greater than 0, which triggers the only branch containing `exit 1`:

```bash
if [[ $ISSUES -gt 0 ]]; then
  echo "{\"systemMessage\": \"Found $ISSUES code quality issues. Please fix before completing.\"}"
  exit 1
fi
```